**Prompt caching was the first thing we measured in our Claude API latency search, so it's exempt from the removal check at the end, right?**

No, caching gets removed once like every other kept change. After the search picks its two results (the fastest eligible configuration at no more than today's cost, and the fastest within the cost limit), each kept change is taken out once, in the same eval passes as that result, to find its share of the gain.

Sweep settings are included. If a result changed the model, effort, thinking or fast mode, that setting counts as a kept change, and you remove it by setting it back to the value used by the baseline, meaning your current setup.